**Copied files, repeated builds**

Adding a host to a Claude Enterprise MCP tunnel by copying the first host's files spares the engineer a step, as does having completed that step earlier for the same install. Otherwise, on a network with a forward proxy, the step comes before installing: setting up the forward proxy. Verifying a different release than the one the proxy images came from brings extra work, because those forward proxy images need a rebuild on the release under verification.